**Q: Three ways to retry a refusal on Claude and I can't tell which is mine. Quick decision rule?**

Go by how your requests are built:

- **You write your own retry logic:** redeem the fallback credit token yourself. Fallback credit is the Messages API beta (`fallback-credit-2026-07-01`) that spares you from paying to cache a conversation again on the second model.
- **You need no custom logic:** pick server-side fallback or client-side fallback. Each one applies the credit on your behalf, so there is no token to pass around.
- **Your requests use Resumable Messages:** retry on the other model with the resumption token, which yields the same credit.

All three routes end with the same caching credit. They differ in who handles the token and which token it is.